**The incomplete block in a Resumable Messages refusal retry**

The incomplete block is the content block that was still unfinished when Claude refused. In a Resumable Messages retry on another model (Claude API, beta header `resumption-2026-10-08`), the other model never sees it. That holds for both retry choices: when the other model takes over the turn, and when it starts the turn again. Remove the incomplete block from the application's display.